A product manager once chose a favorite model for new projects in **Settings**. His administrator is about to prune the model list and asks what will happen to new project chats if that favorite disappears.

In Claude Desktop on third-party (3P), with `alwaysStartWithDefaultModel` unset, version 19.28495.1 or later picks the model for a new project chat this way:

* If the model that the user saved for new projects in **Settings** is on the organization's list, the chat starts on it.
* If the user saved none, the chat starts on the default model.
* If the saved model has left the list, the chat starts on the default model. In Claude Desktop 20.10192.0 or later, it starts on the model that replaces the saved one, if there is one.

When the list is set with `inferenceModels`, the default model is its first entry.